"The bitter lesson" is a concept in AI research. As Anthropic describes it, it is the observation that encoding human-specific reasoning into models consistently underperforms compared to giving models general capabilities and letting them find their own approaches. Jackie Bow, technical lead for Anthropic's Detection Platform Engineering team, and her colleagues have been thinking about what the concept means for detection and response, the field of their CLUE (Claude Looks Up Evidence) platform.